An effective Claude API rate is cost divided by tokens, and it blends different prices if the rows being divided mix them. To keep prices apart when working from the Usage and Cost Analytics API, the `/v1/organizations/analytics/cost` read and the `/v1/organizations/analytics/usage` read get the same grouping. Both are always grouped by `model` and `service_tier`. Where pricing also varies by one of `context_window`, `speed` or `inference_geo`, that dimension joins the grouping on both reads.